Two claude.ai projects at a craft brewery's distributor were moved to the newer project type, one in November 2026 and one in January 2027. The later one shows its sales-territory labels, and the earlier one shows none. The developer asks whether labels are supposed to survive the move.

Normally they are. An upgrade archives the classic project and creates an upgraded project in the new projects experience, and the upgraded project normally gets the classic project's tags. The exception concerns the date: projects upgraded on or before November 30, 2026, might need their tags added again.

He checks each project upgraded by that date and restores missing tags through Claude Platform's project tag endpoints (beta, header `ce-project-tags-2026-10-09`). He uses the upgraded project's ID, because a tag set with the classic ID after the upgrade stays on the classic project.